**Same displayed value, different outcomes when adding Claude Tag plugins**

Two plugins can show an identical setting, yet only one goes into a Bundle. For the first, nobody ever picked a setting, so the add isn't blocked by it. For the second, an administrator marked it unavailable, and the request returns `400` with `plugin_not_available`. An administrator can cause the same block one level up, by marking the marketplace default unavailable, which affects plugins lacking an organization-wide setting. The value in question is `not_available`, as checked by Update Bundle Plugins in the Claude Tag API, a beta restricted to Claude Enterprise organizations.